Protected health information (PHI) bound for Claude on Microsoft Foundry calls for one Anthropic data handling arrangement, not two. An organization handling PHI can leave legacy zero data retention (Legacy ZDR) aside and use HIPAA readiness. Some uses stay outside it, starting with Claude Code sessions that run through Foundry. Because that is not the only exclusion, the organization should read through the others first and send PHI only afterward.